**If a command in the sandbox has a registry token, could it publish a package even though networking is `limited`?**

Yes, provided the registry's host is allowed. A Claude Managed Agents cloud environment (beta) decides network access by host and pays no attention to the operation. Once a host is reachable, whether through `allowed_hosts` or through `allow_package_managers`, the sandbox can send it any request. Uploads are included, such as publishing a package or running `git push`, and they use whatever credential the command supplies.

Go's module services, such as `proxy.golang.org`, are the exception: they accept only some `GET` and `HEAD` requests. For every other allowed host, plan on writes being possible, including writes that a prompt injection in untrusted input could trigger to copy files out.